`version` is optional in an `agent` entry of `multiagent.multiagent_20261001.subagents.enabled.predefined_agents`, the list of agents that an `anthropic_beta_agent` can spawn as session threads in the Anthropic Terraform provider. When it is omitted, the entry stays at the version that was latest when the agent was added. Removing an existing `version` keeps the current version. An omitted version moves to the latest when the entry's `id` changes or when its position in the list changes. The entry below, which points to another `anthropic_beta_agent` resource named `researcher`, omits it.

```terraform
predefined_agents = [{ agent = { id = anthropic_beta_agent.researcher.id } }]
```